**Q: What does the report-builder skill in Anthropic's Small Business plugin actually do?**

A: It takes a plain-English description of a recurring report and turns it into a real, repeatable report. The skill is part of Anthropic's Small Business plugin, published in the GitHub repository anthropics/knowledge-work-plugins. From the owner's description, it defines the metrics, pulls them from whatever data sources are connected, and delivers two things: a summary in chat and an XLSX (Excel-format) workbook. It then saves the report's definition, so the same report can rerun on demand or on a schedule. The owner describes the report once, and the saved definition means it never has to be described again.